**Finding the service account behind a federation rule**

To learn which service account a workload identity federation rule points at, look in the rule's JSON for an ID beginning with `svac_`. The sample response of the Claude API endpoint `GET /v1/organizations/federation_rules/{federation_rule_id}` (Get Federation Rule) shows `svac_01SDCCSbTxrXDpWc1phhtcfK` under `service_account_id`, next to a `service_account_name` and a `type` of `"service_account"`. Those three fields sit together inside the object named `target`.